# Zoom RTMS Environment Variables: SDK Compared with Manual Implementation

A backend can connect to Zoom Realtime Media Streams (RTMS) through the `@zoom/rtms` SDK or by implementing the WebSocket protocol manually. The `zoom-rtms` skill, part of the partner-built Zoom plugin in Anthropic's `knowledge-work-plugins` repository, lists a different set of environment variables for each approach. SDK names begin with `ZM_RTMS_`, and manual names begin with `ZOOM_`.

| Purpose | SDK | Manual implementation |
|---|---|---|
| Client ID | `ZM_RTMS_CLIENT` | `ZOOM_CLIENT_ID` |
| Client secret | `ZM_RTMS_SECRET` | `ZOOM_CLIENT_SECRET` |
| Webhook validation token | none listed | `ZOOM_SECRET_TOKEN` |
| Webhook server | `ZM_RTMS_PORT`, `ZM_RTMS_PATH` | none listed |
| Logging | `ZM_RTMS_LOG_LEVEL`, `ZM_RTMS_LOG_FORMAT`, `ZM_RTMS_LOG_ENABLED` | none listed |

Only two SDK variables are marked as required. `ZM_RTMS_CLIENT` holds the Zoom OAuth Client ID and `ZM_RTMS_SECRET` holds the Zoom OAuth Client Secret.

The remaining five SDK variables are optional. For the webhook server, `ZM_RTMS_PORT` defaults to 8080 and `ZM_RTMS_PATH` defaults to `/`; the skill's sample configuration changes the path to `/webhook`. For logging, `ZM_RTMS_LOG_LEVEL` accepts error, warn, info, debug or trace, `ZM_RTMS_LOG_FORMAT` accepts progressive or json, and the sample sets `ZM_RTMS_LOG_ENABLED` to `true`.

The manual list is shorter, with three entries:

```bash
ZOOM_CLIENT_ID=your_client_id
ZOOM_CLIENT_SECRET=your_client_secret
ZOOM_SECRET_TOKEN=your_webhook_token   # For webhook validation
```

Its third entry, `ZOOM_SECRET_TOKEN`, carries the webhook token and is used for webhook validation.